**Q: I'm new to the Small Business plugin. If inbox-manager passes an email along to some other skill, how do I find out where it went?**

The digest tells you. In Anthropic's Small Business plugin, the inbox-manager skill's email digest has a "Handed off" section with one line per item. Each line names the receiving skill and what happens next: where the item now sits and what you say to pick it up. The skill's digest format reference gives this example:

```
→ ap-processor — bill staged there; say 'process my bills' to review
```

Here ap-processor is the receiving skill, the bill is staged with it, and "process my bills" is the phrase that brings it up for review. The stated reason for the detail is that "A handoff line the owner can't act on is a dead end."